Automatic use is the loading stage in which Claude picks up an Agent Skill on its own. With a supported model such as `claude-opus-5-6`, each Skill listed in the Messages API `container` contributes its name and description to the system prompt. Claude then loads and uses a Skill when it is relevant to the request, and it reads the Skill's full instructions only when they are needed. Listing Skills that a task won't use is still best avoided, because unused Skills affect performance.